Only `managed-agents-2026-04-01` appears in the list of required beta headers for prebuilt self-hosted workers in Claude Managed Agents. No second header is listed for the workers themselves. These workers claim sessions from a queue and execute tool calls on your own hosts, and they are in beta on every model, on both the Claude API and Claude Platform on AWS.